**Cancel a Message Batch with curl on the Claude API**

The beta Cancel a Message Batch endpoint is called from curl as a POST with no body, sent to `api.anthropic.com`:

```bash
curl https://api.anthropic.com/v1/messages/batches/$MESSAGE_BATCH_ID/cancel \
    -X POST \
    -H 'Content-Length: 0' \
    -H 'anthropic-version: 2026-10-21' \
    -H "Authorization: Bearer $ANTHROPIC_API_KEY"
```

`$MESSAGE_BATCH_ID` holds the ID of the batch to cancel, and `$ANTHROPIC_API_KEY` supplies the API key as a bearer token. The `Content-Length: 0` header matches the empty request, and the call may be made any time before the batch's processing ends.